A bootcamp instructor is preparing a lesson on apps that run inside Zoom and wants one official example project for students to read, ideally one whose library version hasn't fallen behind. The migration guide in the Zoom plugin's zoom-apps-sdk skill, found in the GitHub repository anthropics/knowledge-work-plugins, lists the status of five official Zoom Apps sample repositories and singles out one of them.

According to that guide, zoomapps-sample-js uses the Zoom Apps SDK package `@zoom/appssdk` at ^0.16.26, its status is "Current", and it is the "Best reference" among the samples. That version matches the guide's own recommendation of v0.16.26 or later. The other four samples it lists use versions from 0.16.0 to ^0.16.21 and are marked outdated or slightly outdated. The instructor therefore builds her lesson around zoomapps-sample-js.